**Q: My KMS key registered fine on Claude Platform on AWS, then attaching it to the workspace failed. Did I skip a validate step?**

You didn't, since no separate validation step exists for customer-managed encryption keys (CMEK) on this platform. Validation happens implicitly during attachment: the attach call runs an encrypt/decrypt round with the key. A faulty key policy therefore shows up when you attach the key to a workspace, and a successful registration doesn't prove that the policy is right. Start by checking that the policy grants access to the `aws-external-anthropic.amazonaws.com` service principal. You can register and attach keys in the Claude Console, or use the external key endpoints, which are authorized through IAM actions.